**Claude Tag channel removal fails in Terraform: status `400`, no error code. Try `enabled = false`?**

That won't fix it. Turning Claude off is the remedy for the `slack_channel_enabled` error code. A `400` that carries no code on a removal points to a different cause: the channel has a setting that stops the Claude Tag API from removing it.

Handle it outside the API. Stop managing the `anthropic_beta_claude_tag_slack_channel` resource, either with a `removed` block or by running `terraform state rm` before you delete the resource block. `deletion_protection` doesn't get in the way of either one. Next, ask an organization owner to remove the channel in claude.ai. The Claude Tag API is in beta and is available to Claude Enterprise organizations only.